After switching network providers, a shipbuilder has new outbound addresses, and its network engineer wants the permitted-address list for Claude Enterprise to come from the same repository that drives the firewalls. She also wants a nightly job that only checks whether the two still match.

The Admin API IP allowlist endpoints, which are in beta, support both jobs with different Enterprise Admin API key scopes. The nightly check needs only `read:ip_allowlist`, which reads the organization's IP allowlist. The deployment job needs `write:ip_allowlist`, which reads the allowlist and also replaces it.

That second scope is unusual. The other write and delete scopes leave read endpoints uncovered, but `write:ip_allowlist` includes reading, so the deployment key doesn't need `read:ip_allowlist` beside it. The primary owner is the person who can select these scopes.